Claude for Outlook, the Claude add-in for Microsoft Outlook, can triage an unread inbox into three groups: what needs the user, what Claude can handle, and what is noise. It searches, triages, and moves mail only in the user's own mailbox. Shared mailboxes are not supported, and neither are mailboxes that the user opens as a delegate. Triage looks beyond the open email, so it also needs a one-time approval to read the mailbox.